**Meeting minutes: moving an inventory script off its `read:org_audit` key**

*Present:* Tomás (parent organization owner), Mei (parent organization admin), Rahul (script maintainer).

**1. Eligibility.** Rahul asked whether one new Admin API key could cover all the Claude organizations under the parent. Tomás confirmed both conditions: the parent is enrolled in Centralized Management, and it includes a Claude Enterprise organization. The key will be created at https://admin.claude.com/api-keys under **Identity and access**, the page where such keys are also deleted.

**2. Scopes.** The key being replaced holds `read:org_audit`. Its successor takes four scopes in place of that one:

```text
read:compliance_activities
read:compliance_user_data
read:compliance_org_data
read:rbac_groups
```

**3. Who creates it.** Mei offered. Tomás pointed out that a parent organization admin can create and delete a cross-organization key only when it has group scopes alone, and this key includes Compliance API scopes, which call for the parent organization owner. Mei noted that she could still create a parent-level `read:analytics` key if one were wanted, since owners and admins both may. Tomás takes the task.

**4. Remaining gap.** Rahul said that the script lists members and pending invites. Reading members, invites, or custom roles takes an additional key with `read:members`, created in each organization. The script will hold one of those per organization alongside the new key.

**Actions.**
- Tomás: create the four-scope key on admin.claude.com.
- Rahul: request a `read:members` key from each organization, switch the script to the new keys, and check that its calls succeed.
- The old key is deleted after Rahul confirms.